**Q: I'm covering for someone who paused the scheduled posts in his Claude channel. I need the Friday digest, but I figure only he can restart it since he created it?**

You can restart it yourself, as long as you're in the channel. In Claude Tag, Claude's Slack integration, control over a channel's standing work isn't limited to the person who scheduled it. Anyone in the channel can list that work, edit it, or disable it. So if covering for him calls for one of the paused routines (the scheduled posts, such as the Friday digest or a Monday follow-up sweep), you can turn that routine back on early without waiting for him to come back.